An appliance maker's repair assistant puts a full service manual in its system prompt. After marking the manual for reuse, the developer checks the very first response and is puzzled: the input count is tiny, nothing was read from storage, and it looks as if the manual went missing.

Those numbers are what prompt caching on the Claude Messages API reports for a first request. When the last block of the system message carries `"cache_control": {"type": "ephemeral"}`, the response's `usage` splits the input across three fields:

- `input_tokens` counts the user message only.
- `cache_creation_input_tokens` counts the entire system message, manual included.
- `cache_read_input_tokens` is 0, because a first request has no cache hit.

The manual was processed and written to the cache, so its tokens appear under the creation field. In the Python SDK, `print(response.usage.model_dump_json())` displays all three values for a returned `response`.